**Troubleshooting: Claude Code spends context on material unrelated to the task**

**Symptom.** During a small bug fix, the session carries instructions and tool descriptions that have nothing to do with the bug, or Claude reads file after file to find one definition.

**Cause 1: area-specific rules live in `CLAUDE.md`.** That file loads in every session. Move a rule that matters in only one directory to a Markdown file in `.claude/rules/` with a `paths:` filter, so it loads only while Claude works there. Saved as `.claude/rules/api.md`, this example applies to TypeScript files under `src/api/`:

```markdown
---
paths:
  - "src/api/**/*.ts"
---
- Validate request bodies with the zod schemas in src/api/schemas/, don't hand-roll checks
```

**Cause 2: a long procedure lives in `CLAUDE.md`.** Move it into a skill, which is a procedure stored at `.claude/skills/<name>/SKILL.md`. For skills that Claude can start on its own, only the name and description are visible in every session, and the full file is read when a task calls for it. A lengthy release procedure kept this way no longer weighs on the bug fix.

**Cause 3: too many MCP servers are connected.** MCP servers link Claude Code to outside systems, and each connected one adds its tool names and instructions to the context. Open the `/mcp` panel and turn off those you don't need.

**Cause 4: Claude is searching for definitions by reading.** In a typed language, install a code intelligence plugin. Claude can then jump directly to a definition.